The social studies reference of `k12-lesson-plan-creation`, a skill included with Claude for Teachers, limits what Claude asks a teacher while gathering inputs. Its instruction reads: "Do not ask about Taking Informed Action, multi-discipline integration, or curriculum context — those are out of scope for this skill." Taking informed action is part of the last stage of the C3 Framework inquiry arc, but it is not something the teacher is questioned about.